# Worked example: adopting Claude Models on Google Cloud in a third-party deployment

Priya administers a third-party (3P) deployment of Claude Desktop and planned four changes around v19.28495.1 (2026-12-15).

**Choosing the provider.** That release put two new inference providers in the Admin Console: Claude Platform on AWS and Claude Models on Google Cloud (Anthropic managed). Priya chose the second, which also gained Google sign-in.

**Setting up Google sign-in.** She waited until every computer had the version, as the setup requires, and then filled in these keys:

| Key | What she entered |
|---|---|
| `inferenceCredentialKind` | `interactive` |
| `inferenceVertexOAuthClientId` | ID of a desktop-app OAuth client |
| `inferenceVertexOAuthClientSecret` | that client's secret |
| `inferenceModels` | the list of models |

**Helping a gateway team.** A separate group signs in with `inferenceGatewayOidc` and the `broker` flow, which uses the operating system's account broker. The release added `browserFallback` to that key and to `inferenceIdpOidc`. Priya registered the redirect URIs of both flows first, left `resource` unset, and set `browserFallback` to `true`, so sign-in continues in the browser if the broker is missing or fails.

**Applying Admin Console settings.** She named her organization in `allowedAdminConsoleOrgUUIDs`, a new key in Claude Code's managed settings that applies the named Admin Console organization's settings after sign-in. Her settings file was new, so it also got `"parentSettingsBehavior": "merge"` to keep Desktop's policy.

**Enabling Slides.** Design and Slides had moved from beta to generally available but remained off. Priya turned on `artifactsEnabled` and `artifactsSlidesEnabled`; adding `artifactsDesignEnabled` would have enabled Design too.